Some delegated tasks may have changed models partway through, and Noor, a QA engineer, wants to flag those runs for a second look. Recording only the starting model in Claude Code gives her no way to tell.

The field she needs is `modelsUsed`. It appears in the `tool_response` that a `PostToolUse` hook, a handler run after a tool call, receives when a foreground `Agent` call finishes; `Agent` is the tool that spawns a subagent. The array lists the models used in order, with consecutive repeats collapsed, as in `["claude-sonnet-4-5", "claude-haiku-4-5"]`. Claude Code sets it only when the model was swapped mid-run, so on a `completed` response its presence is her flag.

```python
import json, sys

resp = json.load(sys.stdin)["tool_response"]
swapped = "modelsUsed" in resp
```